A warehouse team runs a Ruby script in which Claude checks stock levels through a tool. Priya, who maintains it, wants a log line with Claude's words each time a reply is complete. She has no use for partial text, and she doesn't want tool-call blocks in the log.

The Anthropic Ruby SDK's beta tool runner, created with `client.beta.messages.tool_runner`, executes tools and continues the conversation automatically. Its `#each_message` method processes each message after Claude responds, which suits filtering content or triggering actions. Priya filters each message's content down to the text blocks:

```ruby
runner.each_message do |message|
  text_blocks = message.content.grep(Anthropic::Models::Beta::BetaTextBlock)
  puts "Claude says: #{text_blocks.first&.text}" unless text_blocks.empty?
end
```

The `grep` keeps only `Anthropic::Models::Beta::BetaTextBlock` entries, and the `unless` skips any message that contains no text. The same block is where she would trigger an action, such as alerting a buyer.